**Side by side: Claude Code on API keys and Claude Code on Claude Enterprise**

Claude Code can operate under zero data retention (ZDR), in which prompts and responses are not stored at rest after the response is returned, unless law or misuse prevention requires it. Two separate offerings provide this, and the way Claude Code is accessed determines which one is relevant.

| | Pay-as-you-go API keys | Claude Enterprise |
|---|---|---|
| Organization type | Commercial organization | Claude Enterprise organization |
| Offering that supplies ZDR | Legacy ZDR arrangement for the Claude API | ZDR for Claude Code on Claude Enterprise |
| Condition for coverage | The organization has that arrangement | Anthropic has enabled the offering for the organization |
| Described at code.claude.com/docs/en/zero-data-retention | No | Yes, including disabled features and how to request enablement |

The last row prevents a common mix-up. That page has "Claude Code" and ZDR as its subject, so API key users may take it as their reference, yet it addresses Claude Enterprise organizations only and does not explain Legacy ZDR.

Two rules hold in both columns. First, ZDR is enabled per organization. Creating another organization under an existing account does not extend ZDR to it automatically, and the Anthropic account team has to enable ZDR for each new one. Second, turning on metrics logging in Claude Code places productivity data, such as usage statistics, outside ZDR, where it may be retained.